**All I keep finding are fragments. What does a whole Claude API compaction call look like in Go, from params to send?**

This request uses the Anthropic Go SDK and Claude Opus 5.6. Compaction is a beta context-management edit, so the params carry both a beta string and an edit entry:

```go
params := anthropic.BetaMessageNewParams{
    Model:     "claude-opus-5-6",
    MaxTokens: 16000,
    Betas:     []anthropic.AnthropicBeta{"compact-2026-01-12"},
    ContextManagement: anthropic.BetaContextManagementConfigParam{
        Edits: []anthropic.BetaContextManagementConfigEditUnionParam{
            {OfCompact20260112: &anthropic.BetaCompact20260112EditParam{}},
        },
    },
    Messages: []anthropic.BetaMessageParam{ /* ... */ },
}

resp, err := client.Beta.Messages.New(ctx, params)
if err != nil {
    log.Fatal(err)
}
```

Put your conversation history in `Messages`. The edit struct is empty in this form and is passed as a pointer. One warning applies when you read `resp.Content`: a `BetaCompactionBlock` carries a summary that can hold secrets, so don't display or log it.